Snapshot tests for a résumé-builder's backend compare a declined Claude API response against a saved copy. After a teammate's branch merged, the comparison failed on two keys nobody had seen: `fallback_credit_token` and `fallback_has_prefill_claim`.

Both keys belong to `stop_details`, the object that accompanies a refusal, meaning a 200 response with `stop_reason: "refusal"`. They are present when one of the fallback credit betas is in use. The saved copy was recorded without such a beta, and the merged branch turned one on.

The developer should keep two snapshots, one for each configuration, or mark the two fields as optional in the response type. Code that reads them belongs behind the same switch that enables the beta. Neither field should be used to detect a refusal, since that test is `stop_reason`, with or without a beta.